Dana administers her company's Slack workspace and is about to let colleagues connect it to Claude Desktop on third-party (3P). She would prefer that Anthropic not hear about it when someone's access is revoked.

What Anthropic hears depends on which Slack app people sign in through. If they use Anthropic's Slack app, as they also do with Slack's own plugin for Claude, Slack notifies Anthropic when a user's sign-in is revoked or a workspace removes the app. That notice names both the workspace and the user.

Dana can avoid the notices by using her organization's own Slack app. She enters that app's client ID in the Slack connector's entry, and the timing matters: she must do it before users sign in. Whichever app she picks, Slack messages that Claude reads or writes still go to the inference provider as part of the conversation.